**Which guide do I follow to go from Claude Opus 4.5 to Claude Opus 5.5?**

*We've settled on `claude-opus-5-5` as our replacement for Claude Opus 4.5. I assumed the Opus 5.6 migration guide has nothing for us. Is that right?*

No, that guide is useful to you. The Claude Opus 5.6 migration guide lists what to change when you leave Claude Opus 4.5 (`claude-opus-4-5-20251101`), and most of those changes also apply when the destination is Claude Opus 5.5.

"Most" is short of "all", so don't treat the two targets as identical. Anthropic's page "What's new in Claude Opus 5.6" explains how Claude Opus 5.6 and Claude Opus 5.5 differ. Read it alongside the migration guide while you plan the move to `claude-opus-5-5`.